The analytics usage and cost endpoints of Claude Platform belong to the Usage and Cost Analytics API, a beta launched on October 29, 2026 with the `analytics-usage-cost-2026-08-24` beta header:

```
/v1/organizations/analytics/usage
/v1/organizations/analytics/cost
```

They report token usage and cost for Claude Console and Claude Enterprise organizations. Results can be filtered and grouped by dimensions such as model, workspace and API key, and also by the user or service account behind each request.